**OpenTelemetry `claude_code.llm_request` spans in 2.1.347**

`claude_code.llm_request` spans, which Claude Code exports through OpenTelemetry, changed in version 2.1.347 on December 14, 2026. The `gen_ai.request.model` attribute dropped the `[1m]` tag, and `gen_ai.response.id` became the message ID, which is absent on failed requests. The release also added retries to exports over HTTP when the collector can't be reached, along with support for IPv6 addresses and `user:password@` in endpoints.